A genealogy site shows a green "all clear" label on a member's account, yet the family-history summarizer just had a request refused. The developer assumes the label logic is buggy.

It may be working correctly. The label reads `enforcement_status` from the member's user profile, the Claude Platform record whose ID accompanies that end customer's inference requests. The value `unrestricted` means only that the profile shows no open restriction or ban. Anthropic can still refuse a request carrying the profile's ID for a reason the enforcement fields don't display.

If the developer asks Anthropic about the refusal, two identifiers belong in the message: the request ID of the refused call and the user profile's `uprof_` ID. Logging both on every refused call keeps them on hand, and the label is better worded as "no open action shown."